A flashcard app's backend on Compute Engine reads a Claude credential from a file that someone pasted onto the disk months ago. The team would like the machine's Google identity to earn it temporary access instead.

Workload Identity Federation with Google Cloud is built for this. The workload asks the instance metadata server for a Google-signed identity token for its attached, user-managed service account, then exchanges it for a short-lived Claude API access token. Two pieces of setup come first on the Anthropic side: registering the Google issuer, `https://accounts.google.com`, and binding the Google service account to an Anthropic service account. Anthropic checks the token directly through standard OpenID Connect (OIDC) discovery, so validation takes no extra Google Cloud configuration. Cloud Run, Cloud Functions, App Engine, and Google Kubernetes Engine (GKE) with Workload Identity can follow the same flow.